An unattended run of Claude Managed Agents has no person available to review a tool call that has paused for approval under the `auto` permission policy. A script that handles these pauses by replying `allow` each time falls into a pitfall, because blanket approval is the pattern to avoid. In the `managed-agents-2026-04-01` beta, the reply for a run with no one watching is `deny`.